A QA lead named Farid has a Python agent that clicks through his company's desktop software. He has three complaints: it uses an older way of operating the screen, he cannot tune how hard Claude works on a step, and he shortens long sessions with a home-made summarizer. The project pins version 0.74.0 of the Anthropic Python SDK.

One upgrade touches all three. Version 0.75.0 of the Anthropic Python SDK, released on 2025-11-24, added support for Effort, advanced tool use features, Autocompaction, and Computer Use v5. Computer Use v5 concerns the screen control, Effort the tuning, and Autocompaction the long sessions. The same release added support for Claude Opus 4.5. Farid's pin sits one release before these additions, so he should raise it to at least 0.75.0.